**Security review question: can an echo-style custom tool be used to make a model-written URL fetchable?**

It can. `web_fetch` in Claude Managed Agents (beta) opens only URLs that arrived through an accepted source. In a multiagent session, a URL from another agent counts only if it reached that agent through such a source, and the result of a directly called custom tool is one, even when Claude wrote the text and the tool just repeated it. With async tools, Claude calls custom tools from scripts, and two steps come first: Claude reads that the script has ended, then writes the whole URL in a message or a later script. After that the URL can count, even if the tool only repeated input a script built. A result marked `is_error: true` doesn't qualify. Keep `allowed_domains` set on `web_fetch`.